`idle` is the state a Claude Managed Agents session enters when a `web_search` or `web_fetch` setting that passed at create time proves invalid later. The session re-checks the config as it first initializes the tool, emits `session.error` on failure, and does not retry. Recovery has three steps:

1. Correct the setting with a session tools update.
2. Update the agent as well, so that new sessions get the fix.
3. Send a new `user.message`.